`"response_inclusion": "excluded"`, a web fetch tool setting in `web_fetch_20260318` or later, does not remove every fetch result from a Claude API response. Two kinds are always returned in full: results from direct calls, and results from code execution calls that paused before completing. The API keeps them so that the application can send them back in the next request.